**Questions and answers: output and tools of the `notebook-review` command**

These questions concern `notebook-review`, a command defined in `.claude/commands/notebook-review.md` in Anthropic's GitHub repository anthropics/claude-cookbooks.

**Where does the review end up?**
Claude is instructed to post it as a comment on the pull request. The command gives the exact form to use:

```
gh pr comment $PR_NUMBER --body "your review"
```

**How is the review organized?**
The command asks for a clear summary sorted under three headings. What looks good is marked ✅, suggestions for improvement are marked ⚠️, and critical issues that must be fixed are marked ❌. Only the ❌ category is worded as mandatory; the ⚠️ category holds suggestions.

**Is the posting command among the permitted tools?**
Yes. The file's frontmatter, the block of settings at its top, has a field named `allowed-tools` that sets which tools the command permits. Its first entry is `Bash(gh pr comment:*)`, the pattern that corresponds to the posting command shown above.

**Which other `gh` commands does the field list?**
Two more pull request patterns appear, `Bash(gh pr diff:*)` and `Bash(gh pr view:*)`. A fourth Bash entry, `Bash(echo:*)`, completes the Bash group.

**What else is in `allowed-tools`?**
After the four Bash patterns come `Read`, `Glob`, `Grep` and `WebFetch`, which brings the field to eight entries.